**Q: Where does the launch review memo get its format and that header at the top?**

Both come from the plugin's configuration file. Step 5 (Assemble the review) of the launch-review skill, in the product-legal plugin of Anthropic's claude-for-legal repository, directs Claude to `~/.claude/plugins/config/claude-for-legal/product-legal/CLAUDE.md`. The memo's layout follows what is recorded there under "Launch review process → output format". The work-product header that Claude prepends to the memo comes from `## Outputs` in the same file. That header is not the same for everyone: it differs by user role, and the role is recorded under `## Who's using this`.